**Keeping track of a long-running task across MCP requests**

A long-running task outlives the request that started it, and an application-level handle is used by more than one request. Since the Model Context Protocol (MCP, version 2026-07-28) is stateless, a server should not work out from the connection or from previous requests which task or handle is meant. The client has to name the state every time it sends a request that depends on it. MCP makes this a MUST: such state is referenced by an explicit identifier passed on each request.